**`auditd` and file auditing for Claude Desktop SSH sessions**

`auditd` on Linux is one example of auditing file access on the remote machine itself, which is the way to record which files a Claude Desktop SSH session reads or writes. The SSH server's SFTP log can't serve as a complete record, because it misses files that don't go through the server's SFTP service. Examples include files that Claude Code reads and edits directly on the machine, and some files that Claude Desktop reads, saves, and transfers.